A backend developer keeps an `env` block in his personal `~/.claude/settings.json`, and his team has committed one in the project's `.claude/settings.json`. Having heard that environment variables stand outside Claude Code's settings precedence, he assumed the usual ranking of files didn't apply to these blocks.

It does apply. An `env` block written inside a Claude Code settings file is an ordinary settings key, so it follows the normal levels: managed settings first, then command-line `--settings`, project local, shared project, and user last. The team's shared project file therefore ranks above his user file, and `.claude/settings.local.json` is where a personal override for that one project belongs.

The rule he heard concerns variables exported in the shell, such as `ANTHROPIC_MODEL`. Those aren't a level in the stack, and whether the variable or its paired settings key applies is decided per pair.